**Set up programmatic access** is an option that the Claude Console shows while a developer creates an MCP tunnel, the Claude Platform research preview feature that lets Claude call a private MCP server. For manual credential provisioning the option stays off. The Docker Compose quickstart for MCP tunnels provisions credentials manually, so anyone following it clicks **New tunnel**, names the tunnel and leaves **Set up programmatic access** off.